Dele runs a small game studio whose staff talk on Discord all day. He would like old conversations to turn up when someone searches for a past design decision, and he asks whether his messaging tool is covered.

In the Enterprise Search plugin of anthropics/knowledge-work-plugins, messaging tools fall under the chat category, written `~~chat` in the plugin files. The included server for chat is Slack. Microsoft Teams and Discord are listed as other options.

An included server is an MCP server, the component that connects a tool to the plugin, that comes pre-configured in `.mcp.json`. Discord is not among those, so Dele would connect an MCP server for it himself. That works because the plugin is tool-agnostic and accepts any MCP server in a category. Once Discord is connected, `~~chat` resolves to it.